Claude Fable 5.2 solved 20.3% of Anthropic's internal repository tasks at $27.96 USD per solved task under a 16,384-token response cap, which ended 85% of attempts. At 64,000 it solved 77.4% at $24.42, with 2% cut off. Claude Opus 5.5, measured separately, rose from 57.6% to 75.6% as cut-offs fell from 25% to none, costing $5.38 per solved task both times. Runs used list prices, default Messages API effort and one attempt per task; 16,384 results average two runs and 64,000 results are single runs. The cap being varied is `max_tokens`.